`OfUserMessage` and `OfText` are variant fields in the event unions that the Anthropic Go SDK (beta namespace) defines for Claude Managed Agents, and both take pointers. The struct literal assigned to either one therefore starts with `&`. `OfUserMessage` points to an `anthropic.BetaManagedAgentsUserMessageEventParams`, and `OfText` points to an `anthropic.BetaManagedAgentsTextBlockParam`. Inside the text block, `Text` is written as a bare string literal, with no `anthropic.String` wrapper around it.

```go
event := anthropic.BetaManagedAgentsEventParamsUnion{
    OfUserMessage: &anthropic.BetaManagedAgentsUserMessageEventParams{
        Content: []anthropic.BetaManagedAgentsUserMessageEventParamsContentUnion{{
            OfText: &anthropic.BetaManagedAgentsTextBlockParam{
                Text: "Review the auth module",
            },
        }},
    },
}
```